**Provider-independent tools in self-hosted Claude Managed Agents**

MCP tools, custom tools, and tools executed by your workers are available no matter which inference provider answers the server's model calls. All five `inference.provider` values support them: `anthropic`, `bedrock`, `vertex`, `foundry`, and `gateway`. That sets them apart from the `web_search` and `web_fetch` tools, which only some providers and gateway formats support.